**Who checks a constraint that was removed from the sent schema?**

When a Claude SDK helper strips an unsupported constraint such as `minimum: 100` from a structured outputs schema, Claude gets a simplified schema where the limit survives only as description text. The limit can still be checked afterward in the application's own code, by comparing the response with the original schema and every constraint in it. That job belongs to the helper's response validation, and it happens only with helpers that validate responses.